Picking the right URL for a people task in Claude Enterprise (claude.ai) starts with what you are acting on. After `https://api.anthropic.com/v1/organizations/`, append `users` for someone who already belongs to the organization, `invites` for an invitation, `rbac_groups` for a group, `rbac_groups/{rbac_group_id}/members` for the people inside a group, or `rbac_roles` for a custom role. These are the five user management resources of the Claude Admin API.